A real estate agent asks his AI assistant about a pricing decision that his business partner made last week. The assistant knows nothing about it. It runs under his sign-in, and he never heard the details himself.

This fits the description of a single-player agent in the Claude Academy course Building Effective Human-Agent Teams. A single-player agent operates as an extension of the individual who uses it. It has the credentials that person has, and it knows what that person knows. His assistant carries his credentials and his knowledge, and the partner's reasoning was never part of that knowledge.

If the two partners want one agent serving both of them, the course describes the alternative: a multiplayer agent, which operates as itself and builds memory from every person who works with it.